Kenji has finished his first Claude Code plugin, a changelog writer, and the owner of the team catalog tells him to add it to the list. He wonders how much he has to fill in.

The list is the `plugins` array in `marketplace.json`, the file that defines a plugin marketplace. Each object in it is a plugin entry, and only two fields are required: `name`, and `source`, a string or object saying where to fetch the plugin.

```json
{
  "name": "changelog-writer",
  "source": "./plugins/changelog-writer",
  "description": "Drafts changelog entries"
}
```

Kenji can add more when he needs it. Apart from the directory listing fields, an entry accepts every field of `plugin.json`, the plugin's own manifest, including `description`, `version`, `author`, `commands`, and `hooks`. His relative path resolves from the marketplace root, the directory that contains `.claude-plugin/`.